**Where do I see which context-trimming features a Claude model has?**

*Our conversations get long. I found both "compaction" and "context_management" in the model data. Aren't they the same thing?*

They are separate entries in the `capabilities` object returned by the Claude API's beta List Models endpoint, `GET /v1/models`.

`capabilities.compaction` describes server-side compaction, the feature controlled by the top-level `compaction` parameter. It has a `supported` boolean and reports which `compaction.type` values are accepted, such as `summarize`. The entry itself can be `null`.

`capabilities.context_management` describes context management support and its strategies: `clear_thinking_20251015`, `clear_tool_uses_20250919` and `compact_20260112`, each of which can also be `null`. Note that `compact_20260112` is listed under context management and not under `compaction`.

```json
"compaction": {
  "summarize": {
    "supported": true
  },
  "supported": true
}
```